Three event organizers have been planning a conference in a Slack group direct message that includes Claude. One of them, Sam, set up a daily recap of open questions there. Now the wider volunteer crew wants to read it, and Sam thinks about pointing the recap at the volunteers' channel.

The recap can't be redirected that way. It is a Claude Tag routine, standing work that Claude runs on a schedule, and a routine set up in a group DM posts its output in that group DM only.

If the volunteers need a recurring post, Sam sets up a routine in their channel, where Claude has to be present, since a routine is set up in the channel where it should run. The reverse direction is also closed: Claude doesn't post a channel job's output into a DM or group DM.